# How to show MCP resource templates in a client interface

These steps apply to a Model Context Protocol (MCP) client on schema version 2026-07-28 that lists a server's resource templates. Each one arrives as a `ResourceTemplate`, an object that describes resources available on the server.

**1. Prefer `title` for the label.** It exists for user interfaces and end users, and it is optimized to be understood even by someone unfamiliar with the domain's terminology.

**2. Fall back to `name`.** Because `title` is optional, a template may lack it. The required `name` is intended for programmatic or logical use, but it should be displayed when `title` is absent.

**3. Treat tools separately.** The fallback has one exception. When a `Tool` has no `title`, its `annotations.title`, if present, should take precedence over `name`. Two small TypeScript helpers keep the cases apart:

```typescript
function templateLabel(t: { name: string; title?: string }): string {
  return t.title ?? t.name;
}

function toolLabel(t: {
  name: string;
  title?: string;
  annotations?: { title?: string };
}): string {
  return t.title ?? t.annotations?.title ?? t.name;
}
```

**4. Decide whether to render icons.** A template's optional `icons` field is a set of sized icons that the client can display. A client that supports icon rendering takes on these format obligations:

| MIME type | Requirement | Notes |
|---|---|---|
| `image/png` | MUST | Safe, universal compatibility |
| `image/jpeg` and `image/jpg` | MUST | Safe, universal compatibility |
| `image/svg+xml` | SHOULD | Scalable, but requires security precautions |
| `image/webp` | SHOULD | Modern, efficient format |

**5. Plan for missing icons.** The field is optional, so the list has to work with the text label alone.